**How to move work from the Claude Science app into Claude**

These steps apply to researchers who used Anthropic's standalone Claude Science app and want to continue in Claude on web or desktop, following the instructions Anthropic published on December 15, 2026.

1. **Find the machine that holds the work.** The app saves work on the computer or server where it is installed. Nothing is kept in the Claude account, which is why Anthropic can't transfer it automatically. Losing access to the app does not delete this work.

2. **Check whether an admin has to act.** On Pro, Max, and Ultra plans, work can be moved at any time. On Team and Enterprise plans, an admin may need to allow the move first.

3. **Open the move page on the right computer.** Go to claude.ai/move-claude-science on the computer where the app was used. That page brings projects, chats, files, and project memory into Claude.

4. **Reconnect compute.** If lab machines or clusters were connected to the app, set them up again.

5. **Carry on without an installer.** Claude Science inside Claude requires no separate software. Once setup is done, a long-running analysis can be checked from another computer or from the Claude mobile app.

The location requirement in step 3 follows from step 1: because the work is stored locally, the move starts from the computer where the app was used.